Adding four quarters of earnings per share (Q1, Q2, Q3 and Q4) and dividing the current stock price by that total gives the trailing valuation multiple shown in an earnings preview from the S&P Global plugin's earnings-preview-beta skill. The report template names it LTM P/E (last-twelve-months price-to-earnings) and marks it as calculated from S&P Capital IQ data. The price and each of the four EPS figures link to separate appendix rows, as the first two inputs show:

```html
<a href="#ref-20" class="data-ref">Price $XXX.XX</a>
<a href="#ref-8" class="data-ref">Q1 EPS $X.XX</a>
```